# Effort Levels Mean Different Things on Different Claude Models

Effort is a setting on the Claude Platform that exchanges cost for intelligence, and lowering it does not cost every model the same amount of quality. Anthropic's internal defect-search benchmark shows how wide the variation can be. The task is larger than one context window: about 22 million tokens drawn from 14 public Python package sources, split into 201 parts, with 130 planted defects and deterministic grading. Each configuration ran ten times on Claude Managed Agents. Results are mean F1, a score that combines precision and recall, and mean cost per run.

Claude Opus 5.5, working without subagents, reached 0.850 at `high` ($236 USD) and 0.827 at `medium` ($200 USD), then dropped to 0.489 at `low` ($38 USD). At that setting it trailed Claude Haiku 5.5 alone, which scored 0.577 for only $25 USD. Claude Sonnet 5.5 alone landed at 0.760 for $103 USD.

Claude Fable 5.2, run on November 3 to 4, 2026, before its release, lost far less as effort came down: 0.909 at `high` ($563 USD), 0.877 at `medium` ($378 USD), and 0.866 at `low` ($357 USD). Those were the three highest means on the benchmark. Each one beat Claude Opus 5.5 alone at `medium` and at `high`, for 1.5 to 2.8 times the cost.

Defaults also differ by model. The Claude Sonnet 5.5 figure is at its default of `high`, while the Claude Haiku 5.5 figure is at its default of `medium`. Thinking was left at the Claude Managed Agents default in these runs, which is on, with the model deciding when to think.